Inserts into a brewery's tasting-notes database are rejected during a trial of `claude-sonnet-5-6`. The table was designed around OpenAI replies, with seven required metadata columns, and the OpenAI Python SDK code now points at `https://api.anthropic.com/v1/`. Three of those columns never receive a value.

This matches how the Claude API's OpenAI SDK compatibility layer, which serves official OpenAI SDK clients, fills its responses. Four fields are fully supported and can stay mandatory: `id`, `object`, `created` and `model`. The other three, `system_fingerprint`, `service_tier` and `logprobs`, are always empty, so their columns must become optional or be dropped.

```python
def metadata_row(response):  # result of client.chat.completions.create(...)
    return (response.id, response.object, response.created, response.model)
```

Asking for the missing data changes nothing, because the request fields `logprobs`, `top_logprobs` and `service_tier` are ignored. The layer is primarily for testing and comparing models, not a long-term solution for most use cases.